An application that wants to warn its user when a streamed Claude reply was cut off at the token limit has to find the stop reason among the raw events. The text chunks are the wrong place to look, since `content_block_delta` delivers the incremental content. In the Claude Messages API, information about the message as a whole, including `stop_reason` and usage, arrives in `message_delta`. A TypeScript SDK handler checks for that type:

```typescript
for await (const event of stream) { // stream from client.messages.stream({...})
  if (event.type === "message_delta" && event.delta.stop_reason === "max_tokens") {
    console.log(`Cut off after ${event.usage.output_tokens} output tokens`);
  }
}
```